**`stop_reason` as the controller of a Claude API agentic loop**

The `stop_reason` field on a Claude API response decides whether an agentic loop (the code that runs requested tools and returns their results) makes another pass. With the Python condition `while response.stop_reason == "tool_use":`, the iteration count is settled at run time. A request to `claude-opus-5-6` for a weekly standup over four weeks might take a single pass or several, depending on how the model breaks the task down. Your program does not need to know the number of tool calls beforehand.